**Comparing three sales uses of Claude: Travis Bryant, John Albert and the Salesforce in Claude plugin**

Anthropic has published two accounts from its own sales staff and an announcement of a plugin for sellers. Each involves account research or preparation, but they differ in the tool and in the work described. In sales, an account book is the set of customer accounts that a person or team covers, and a CRM (customer relationship management) system holds the records for those accounts.

| | Who | Tool | Work described |
|---|---|---|---|
| Sales leader | Travis Bryant, Head of US Mid-Market GTM (go-to-market) at Anthropic | Claude Cowork | Customer briefs, weekly forecasts, overnight scoring of 4,000 accounts |
| Business development | John Albert, a business development rep at Anthropic, and his team | Claude | Researching account books, drafting customer replies, ad-hoc requests |
| Plugin | Sellers | Salesforce in Claude | Company research, call prep, pipeline review, drafting CRM updates |

Both staff accounts name the older process that the work used to depend on. Bryant's territory scoring, which he runs overnight across his 4,000-account book, used to take cross-functional teams hundreds of hours. Albert's team, which uses Claude to run inbound and outbound at scale, addresses one-off requests that previously sat in a queue behind data teams.

The plugin is a product rather than one person's workflow. In "Bringing Salesforce into Claude," Anthropic says that sellers can use Salesforce in Claude to research companies, get ready for calls, look over their pipeline of deals and draft CRM updates.